**"Email invitations outside your organization" in Claude**

This setting, found in Organization settings > Artifacts, must be on before Claude Team or Enterprise users can invite outside people to an artifact by email (beta). It's on by default for Team plans and off for Enterprise plans. An Enterprise Owner can turn on "Email invitations within your parent organization" instead, which allows invitations only to colleagues in the company's other organizations. Owners and Primary Owners can't turn on either setting when the organization has a HIPAA-ready configuration.